**`description` in Create Service Account (Claude API, beta)**

`description` is an optional body parameter of `POST /v1/organizations/service_accounts`, the beta Claude API endpoint that creates a service account, a named non-human workload identity in an organization. It holds free text, and its value is either a string or null. The maximum length is 2000 characters.

```json
{
  "name": "ci-deploy-bot",
  "description": "Identity for the CI deploy job"
}
```

The returned `BetaServiceAccount` object has a `description` field as well.